**Letting Claude compute without writing a schema**

A developer of a statistics tutoring app wants Claude to run calculations and starts drafting an elaborate tool description, naming it "calculator."

The Claude API's code execution tool, which runs Bash commands and file operations in a sandboxed container, needs none of that. Its definition has two fixed fields and no further parameters. The `type` field picks the tool version, and `name` has to be `code_execution`, so "calculator" can't be used. In the Python SDK:

```python
client = anthropic.Anthropic()

response = client.messages.create(
    model="claude-opus-5-6",
    max_tokens=4096,
    messages=[
        {"role": "user", "content": "Run code to find the standard deviation of [3, 7, 8, 12]"}
    ],
    tools=[{"type": "code_execution_20250825", "name": "code_execution"}],
)
```

Choosing a newer version, `code_execution_20260120` or `code_execution_20260521`, means changing `type` while `name` stays the same. Every supported model accepts all three versions.